Leila keeps the books for a catering business and wants a script that pulls the invoice files suppliers email to a Zoom Mail inbox. Her developer also plans to fetch basic details about the mailbox and its record of events.

Each of those calls sits in its own single-endpoint group in the granular scopes reference of the Zoom plugin for Claude, in Anthropic's knowledge-work-plugins repository. That file pairs Zoom API endpoints with granular OAuth scopes, the permission strings they list. Under Messages.Attachments, getting the specified attachment for an email uses `email:read:attachment`. Under Mailbox, getting the mailbox profile uses `email:read:profile`. Under History, listing the history of events for a mailbox uses `email:read:history`. All three are `read` scopes, and each is also listed with an `:admin` variant:

```
email:read:attachment:admin
email:read:profile:admin
email:read:history:admin
```